While refreshing an insurer's provider directory, Owen asks Claude about a physical therapy practice and gets a business name and address that differ from his own file. He wants to know where those details came from.

Claude's NPI Registry connector accesses provider data that includes self-reported information from enrollment records in NPPES, the CMS National Plan and Provider Enumeration System for US healthcare providers. That information includes legal business names, practice locations, NUCC healthcare provider taxonomy classifications (the registry's specialty categories), state licensing information, mailing addresses and optional health information exchange endpoints. Practice locations and mailing addresses are both among the data, so Owen can ask Claude to show both for the practice. Because exchange endpoints are optional, a record may not have one. The licensing information is also provider-reported, so an active license has to be confirmed with the state licensing board.